**Reading Imperfect Sources in the data-consolidate Skill**

The data-consolidate skill belongs to Claude for Manufacturing, a plugin in Anthropic's `claude-plugins-official` repository. It joins a plant's scheduled file exports and live connector data into one working dataset. Its instructions cover several ways a source can be flawed before any joining starts.

Age is one such flaw. When an export is weeks out of date and nobody has noticed, the skill tells Claude to make the freshness check loud and to place it at the top of the output, never in a footnote. Volume is another: a folder holding three months of daily files is not read wholesale by default, and Claude is told to offer the latest file or a range of dates.

Partial failures are not supposed to stop a run. For a file that is open and locked, the instruction is to name it and carry on with the others. If a field that the customer added to NetSuite, one of the two supported ERP systems, is missing, Claude reports the gap and never hard-fails. The other ERP, Infor M3, may answer a list call with "Record does not exist." The skill treats that response as an empty result and reports it as empty, not as a failed pull.

Maintenance data raises its own freshness question. Running without a live connector to a CMMS (the plant's maintenance system, with Limble as the worked example) is the default and only a minor degradation. The CMMS is one of roughly ten inputs, and assets and maintenance work orders come through the same scheduled export as everything else. That data then carries the export's freshness, so the report's freshness banner must name it explicitly. Otherwise a reader could take exported maintenance history for this morning's tickets.